**Decision Guide: Does the Semrush Plugin for Claude Match Your Work?**

Three questions help in comparing a team's needs with what the Semrush plugin's Claude marketplace listing describes.

**1. Is your role among those it was built for?**
The listing names four audiences. These are SEO analysts (SEO is search engine optimization), content strategists, marketers and growth teams.

**2. Is your task among the stated uses?**
Seven uses are claimed for the plugin, and each corresponds to a different need:
- If you are choosing search terms to pursue, the listing says you can target the right keywords.
- If you need to examine a website, it says you can audit domains.
- If you are watching rivals, it says you can track competitor performance.
- If your concern is links from other sites, known as backlinks, it says you can close backlink gaps.
- If a site has faults, it says you can fix technical issues.
- If you follow search advertising, it says you can track paid search moves.
- If you monitor a market, it says you can catch market shifts early.

**3. Does asking questions in ordinary words suit how you work?**
All of these tasks are described as happening in natural language. In the listing's words, you "ask a question, get a structured answer built on real data." A content strategist, for instance, could put a question about keywords to Claude as a plain sentence.